**Q: I'm writing error handling for the Claude Tag List Bundles call. Where in the response is the specific error code, and are the endpoint's own codes the only failures I need to cover?**

Read `error.details.error_code` in the response body. For the Claude API's beta List Bundles endpoint (`GET /v1/organizations/claude_tag/bundles`), that nested field holds the method-specific code, for example `api_key_scope_missing` or `organization_level_scoped_api_key_required`. Those two, along with `claude_tag_writes_not_enabled` and `compliance_configuration_restricted`, arrive with HTTP status 403.

The four codes are not the whole set of possible failures. Any Claude API method can also return the general HTTP errors, and List Bundles is no exception. Give your handler a fallback branch for errors that match none of the specific codes.